**Q: The tone matrix in the Brand Voice plugin lists eight contexts. I take it each of the eight also gets a detailed do's-and-don'ts write-up in the template?**

The template lays out four, not eight. Below its Tone-by-Context Matrix, the guideline template in Tribe AI's Brand Voice plugin for Claude Cowork gives Context-Specific Guidelines for cold outreach, discovery calls, proposals and RFPs, and social media. Cold outreach shows the structure, and the other three reuse it:

```
#### Cold Outreach
- **Overall tone**: [description]
- **Opening approach**: [what works]
- **Do's**: [list]
- **Don'ts**: [list]
- **Example**: "[sample opening line]"
```

Each write-up thus holds an overall tone, an opening approach, do's, don'ts and a sample opening line.